# Worked example: new instructions for a Claude Tag Bundle

A platform team has a Claude Tag Bundle, a named set of access that Claude uses in Slack, and wants Claude to name the repository in its answers about code. The `instructions` body parameter of the beta Update Bundle endpoint in the Claude API fits, because its text is added to the instructions of every session that can use the Bundle. The parameter is an optional string or null and accepts up to 10,000 bytes of UTF-8.

The basic form of the call sends `-d '{}'`. The team keeps that form's URL and four headers and fills in the body:

```bash
curl https://api.anthropic.com/v1/organizations/claude_tag/bundles/$BUNDLE_ID \
    -H 'Content-Type: application/json' \
    -H 'anthropic-version: 2026-10-21' \
    -H 'anthropic-beta: experimental-claude-tag-2026-10-21' \
    -H "Authorization: Bearer $ANTHROPIC_API_KEY" \
    -d '{"instructions": "Name the repository when you answer a question about code."}'
```

Status 200 comes back with a `BetaClaudeTagBundle` object. Its shape, shown with placeholder values, is:

```json
{
  "id": "id",
  "created_at": "2019-12-27T18:11:19.117Z",
  "description": "description",
  "display_name": "display_name",
  "instructions": "instructions",
  "type": "bundle",
  "updated_at": "2019-12-27T18:11:19.117Z"
}
```

The team reads `instructions` in the response to confirm the stored text.

Suppose one session started at 10:00, the update landed at 10:15, and a second session started at 10:30. The 10:00 session continues with its original instructions, and the 10:30 session receives the new ones.

To withdraw the rule later, the team sends `{"instructions": null}` or `{"instructions": ""}`, since both clear the field. Sessions already running at that point keep the instructions they began with.